**Can I look up on my side whether a linked customer's organization is eligible to be billed? A successful link proves it, surely?**

It doesn't, and there's nothing for you to look up. With linked billing in Claude Platform OAuth (beta), where your app charges Claude API usage to a customer's Claude organization, that organization has to pay Anthropic directly. Certain organizations that are billed through a cloud marketplace can still complete the link, and afterward each request you bill to them is refused with 403 `user_profile_not_billable`. The organization's status is hidden from you as the app developer. Once you have ruled out your credential and your app's authentication setting, ask the customer how their organization pays for its Claude API usage.